A backend developer named Tunde is tidying up his company's storage layout and has to point one region at a different bucket. The user profile he works on has keys and buckets set for several regions of Claude on Google Cloud's Agent Platform, and he wonders whether he must resend all of them to avoid losing the rest.

He does not have to. The beta Claude API endpoint "Update Google-Managed Data Controls" turns a control on or off, or changes the key or bucket set for a region. Controls and regions left out of the request stay as they are.

```
POST /v1/user_profiles/{user_profile_id}/providers/google/data_controls
```

Tunde puts the profile's ID in place of `{user_profile_id}` and includes only the region whose bucket changes. A `GET` request to that path, "Get Google-Managed Data Controls", returns the profile's encryption keys and storage buckets with each region's status.